**The score on one case moved after two rounds of prompt changes, and I want to know what my Claude app actually did differently. Where do I look?**

Compare that case's trace files across rounds. In the `/claude-api hillclimb` layout, each round has its own `traces/` directory with one transcript file per rep, so the same case and rep can be lined up directly. Diffing `baseline/traces/case_17_rep0.json` against `v2/traces/case_17_rep0.json` shows exactly which behavior changed.

The analyzer, which reads transcripts between rounds and proposes the next change, works from these same directories, and the per-round, per-rep layout is what makes its comparisons possible. Traces are saved for every case, but the analyzer is handed only those from the train split.